**Q: How does Claude actually reach our RainFocus event data? I'd like to know which piece of the RainFocus stack sits in the middle.**

The piece in the middle is called MCP Profiles. The RainFocus connector's listing in the Claude marketplace defines it as the OAuth-secured AI agent connectivity layer within RainFocus Nexus. Three names are involved, and each has a distinct role. RainFocus Nexus is what contains the layer. MCP Profiles is the layer itself, the route through which the connector gives Claude access to your event data, secured with OAuth. The Integration Suite is where that layer is configured, which is why the connector requires Integration Suite access on your RainFocus account.